**Q: I'm reading about MCP servers and they apparently "expose prompts." Isn't a prompt just whatever I type to Claude? How would a server have one?**

The word has a narrower meaning here. In the Model Context Protocol (MCP), Anthropic's open standard for connecting AI applications with tools and data sources, prompts are predefined interactions for specific tasks. They come from the MCP server, which defines them ahead of time and exposes them to Claude, so they are different from a message that you write on the spot. Prompts sit alongside two other capability types: tools, the actions Claude can perform, and resources, the data Claude can access.